**A 400 error from a final assistant message that ends in a space**

Suppose a request to Claude Opus 4.5 (`claude-opus-4-5-20251101`) closes `messages` with `{"role": "assistant", "content": "The answer is "}` and the Claude API answers with a 400 error. The cause is the space after "is". A final `assistant` message is called a prefill, and Claude 4.5 and earlier models, the ones that take prefills while they aren't retired, reject any prefill whose text finishes in whitespace. Ending the text on a visible character, as `The answer is (` does, avoids this error.